Pressing Enter alone, or a number key, no longer answered most Cowork approval cards once third-party deployments had updated on 2026-12-04. Declining took the Esc key. Allowing once took a key combination: Cmd+Enter on macOS and Ctrl+Enter otherwise. Claude Desktop v18.35363.2 was the release that reassigned these approval card shortcuts.